`scroll_to` is the browser tool in Anthropic's beta Messages API that scrolls an element into view. Its `target` is a `BetaBrowserRefTarget`, an element reference obtained from a prior `read_page` or `find` result. The other input, `tab_id`, is optional and defaults to the active tab when omitted. The block type is `BetaBrowserScrollToToolUseBlock`.

```json
{
  "name": "scroll_to",
  "toolset_name": "browser",
  "input": {"target": {"type": "ref", "ref": "ref_7"}}
}
```